**Comparing two Security posture snapshots in Python**

The Compliance API's Security posture results endpoint reports how one organization's controls (Anthropic's recommended settings or practices, rated on a claude.ai page) stand at the moment of the request. It returns no history, so a tool that wants a trend saves its own snapshots. Each listed control has an `id`, a `display_name`, and a `rating` of `passed`, `failed`, `not_attested`, or `descriptive`.

```python
def rating_changes(earlier, later):
    """Each argument is a list of controls saved from one call."""
    old = {c["id"]: c["rating"] for c in earlier}
    for c in later:
        before = old.get(c["id"])
        if before is not None and before != c["rating"]:
            yield c["display_name"], before, c["rating"]
```

The function shows that a rating moved. Explaining the move takes knowledge of attestations, the statements people record about controls.

*`passed` to `not_attested`.* This is a manual control that no longer has an attestation in effect. Someone may have cleared it, or its end date, `review_date`, arrived.

*`passed` to `failed` on an automatic control.* Several causes fit. An accepted risk, which counts as `passed`, may have been cleared, been changed to Failed, or reached `review_date`. An attestation on an automatic or information-only control also ends when the current value changes. With none in effect, the automatic control's rating is simply its check's outcome.

*No change.* An attestation can still have ended. On some automatic controls, an accepted risk ends once the check passes, and the rating reads `passed` before and after.

For who acted and when, query the Activity Feed, which records attesting, changing, and clearing. Automatic endings appear there only some of the time.